**Does `allowed_domains` apply to requests made from shell commands too?**

It doesn't. In Claude Managed Agents (beta), a domain list on `web_fetch` governs that tool, and the `bash` tool isn't limited by it. `bash` runs any command, including requests to whatever hosts the sandbox is allowed to reach. To restrict those, limit the network as well: set the environment's `networking.type` to `limited` and put only the hosts the agent needs in `allowed_hosts`. In a `limited` environment, `allowed_hosts` also constrains the web tools, and any host you add there for `web_fetch` becomes reachable by code in the sandbox.